**Can our telemetry show which of our plugins and skills the Claude Code spend belongs to?**

*We run Claude Code on Bedrock and export OpenTelemetry metrics.*

Yes, as of Claude Code 2.1.359 (January 5, 2027). That release improved the OpenTelemetry cost and token metrics so that they name your own plugins and skills. The change covered Bedrock, Vertex AI, Foundry and gateways that you sign in to, so your Bedrock setup is included.

If you'd prefer the metrics without those names, set:

```
OTEL_LOG_TOOL_DETAILS=0
```

With that setting, the plugin and skill names are hidden from the cost and token metrics.